**Two MCP servers, two tokens, and I want deferred loading on only one. Separate API calls?**

One call covers it. The MCP connector (beta) on the Claude Messages API accepts several remote Model Context Protocol (MCP) servers per request. Give each its own definition in `mcp_servers` and its own `mcp_toolset` in `tools`, linked through `mcp_server_name`. Settings belong to the toolset, so they can differ by server:

```json
{
  "mcp_servers": [
    {"type": "url", "url": "https://mcp.example1.com/sse", "name": "mcp-server-1", "authorization_token": "TOKEN1"},
    {"type": "url", "url": "https://mcp.example2.com/sse", "name": "mcp-server-2", "authorization_token": "TOKEN2"}
  ],
  "tools": [
    {"type": "mcp_toolset", "mcp_server_name": "mcp-server-1"},
    {"type": "mcp_toolset", "mcp_server_name": "mcp-server-2", "default_config": {"defer_loading": true}}
  ]
}
```

Here `defer_loading` applies to `mcp-server-2` alone. Send one MCP beta header with the request, such as `mcp-client-2026-11-21`.